For a long time, a greeting-card verse generator had an all-or-nothing choice about where Claude ran, and its developer now wants to decide call by call. The old choice was the legacy global routing opt-out, an organization-level setting that restricted every request to US-based infrastructure.

Claude Platform replaced it with two mechanisms: workspace-level controls and the `inference_geo` parameter. The parameter gives request-level flexibility, since each API call can specify `"us"` or `"global"`. With the Python SDK:

```python
client = anthropic.Anthropic()

response = client.messages.create(
    model="claude-opus-5-6",
    max_tokens=1024,
    inference_geo="global",
    messages=[{"role": "user", "content": "Write a birthday verse."}],
)
print(response.usage.inference_geo)
```

The parameter works on Claude 4.6 and later models; earlier models return a 400 error. The value must also appear in the workspace's `allowed_inference_geos` list. A workspace migrated from the opt-out allows only `"us"`, so this call returns a 400 error there until `"global"` is added.